The Function integration, known in Claude as the Function Health connector, limits how much of a member's data is retrieved. When the user asks a health-related question, Claude pulls only the data it needs to answer that specific question. The user's full health record is not accessed unless it is relevant to what the user is asking.